Claude Desktop on third-party (3P), the deployment mode that routes inference through a provider the organization configures, identifies a user by a random device identifier, plus an account where the deployment uses one. Conversations are stored on the local disk of the user's machine, and on the remote host for SSH remote sessions. In standard Claude Desktop, user identity is an Anthropic account and conversations are stored on Anthropic's backend.